`ListenerContext` is the object that `ListenersManager` hands to a listener handler in the TypeScript email-agent demo of Anthropic's claude-agent-sdk-demos repository. It offers nine methods: `notify`, `archiveEmail`, `starEmail`, `unstarEmail`, `markAsRead`, `markAsUnread`, `addLabel(emailId, label)`, `removeLabel(emailId, label)` and `callAgent`. Each email method takes an email ID and delegates to the identically named method on the EmailAPI instance injected into the manager:

```typescript
addLabel: async (emailId: string, label: string) => {
  await this.emailApi.addLabel(emailId, label);
},
```